**Smaller tags in the Zoom plugin's Meetings inventory**

The tag index of the Zoom Meetings API reference in the partner-built Zoom plugin (anthropics/knowledge-work-plugins) groups operations under 19 tags, and thirteen of them hold fewer than ten operations each. TSP has 8 and Polls has 7. Archiving has 6, while In-Meeting Features and Tracking Field have 5 apiece. H323 Devices, Live streaming and SIP Phone each have 4. Summaries and Surveys have 3 each, In-Meeting Apps and Templates have 2 each, and PAC has 1.